# Worked example: resetting an empty marketplace registry in Claude Code

Priya tries to install a plugin and Claude Code answers with `Failed to load marketplace configuration: JSON Parse error: Unexpected EOF`. She opens `~/.claude/plugins/known_marketplaces.json`, the file that lists the plugin marketplaces she has added, and finds that it has no content at all.

**Reading the message.** An empty file counts as a load failure, the same as a file that holds invalid JSON or can't be read. Had the file held well-formed JSON with entries of the wrong shape, she would have seen `Marketplace configuration file is corrupted`, and correcting the named entries would have been the first thing to try.

**Choosing the fix.** Nothing is left to repair, so Priya takes the reset route. She could delete the file, but she writes an empty object into it:

```bash
echo '{}' > ~/.claude/plugins/known_marketplaces.json
```

**Getting the marketplaces back.** Priya had two marketplaces, and they return in different ways.

- One is declared under `extraKnownMarketplaces` in her user settings. Claude Code registers it again the next time she starts Claude Code in a folder she has trusted. The same holds for marketplaces declared under that key in managed settings.
- The other she added herself, so she re-adds it by hand with `claude plugin marketplace add <source>`, putting the marketplace's source in place of the placeholder.

Once she has started Claude Code in her trusted project folder and run the add command, both marketplaces are in the registry again, and she repeats `claude plugin install`.